Claude Models on Google Cloud exists in two offerings whose PDF support is not the same. The Anthropic managed offering supports PDFs through both the Messages API and Managed Agents. The Google managed offering supports them through the Messages API and accepts base64 sources only, so the encoded file has to be included in the request. Model coverage is identical, since PDF support is available for all Claude models in each offering.